**Zero calls to one tool: what to check**

Logs from a Claude API integration show that one defined tool has never been invoked. Two checks address the likely causes. First, compare names across the whole tool list, since a duplicate creates a name collision. Second, read the schema: when it is so generic that the tool's purpose is hard to see, Claude needs concrete samples of how the tool is meant to be used. Those samples go in `input_examples`.